The developer maintaining a translation agency's key inventory adds a column headed "can read the tamper-evident access record" and goes looking for a switch to fill it in. There is no switch, because the Access Transparency transparency log (a beta part of the Compliance API) has no permission of its own. Access follows the Activity Feed. If a key can read the organization's feed, which takes the `read:compliance_activities` scope, it can read the whole log, and this holds for a key issued to the organization and for one issued to its parent.

"Whole" covers more than hashes. Entry bundles, served at `GET /tile/entries/{index}`, hold each event's leaf fields, meaning the event fields serialized into the log. The new column should therefore copy the Activity Feed column row for row, parent-level keys included.